**Cleaning up after `HTTP 401 Unauthorized` in our MCP tunnel client's log (Claude Enterprise): turns out someone stored a different kind of key. Does overwriting it kill it?**

No. The fix for this 401 is to check the token's status on the tunnel's page in claude.ai and then replace the connect token. But if a setup token or another kind of key was stored in its place, that credential stays valid after you swap it out. It should be revoked, with one precaution: revoking it cuts off anything else that uses it. Look for other uses of the key first, and revoke it after that check.